**How do I keep agent code in self-hosted Claude Managed Agents sandboxes away from my GKE cluster's API endpoint?**

List the endpoint's address under `egress.clusterCIDRs` in `cma-values.yaml` when you install the sandboxes chart. The standard Kubernetes install lets sandboxes reach the public internet, and a cluster's API endpoint usually has a public address, so sandboxes could reach it too.

On Google Kubernetes Engine (GKE), print the address with your cluster's name in place of `my-cluster`:

```bash
gcloud container clusters describe my-cluster --format 'value(endpoint)'
```

Then add it to the values file:

```yaml
egress:
  mode: publicInternet
  clusterCIDRs:
    - 203.0.113.10/32
```

In `publicInternet` mode, sandbox code can still send any data that it can read to the public internet. Choose a narrower mode before installing if your agents handle sensitive data or untrusted content.